# Worked example: capping a Claude Managed Agents session at $25

A developer wants one Claude Managed Agents session to spend no more than about $25. The tool for this is the session budget, an optional per-session spend cap that can be set only when the session is created:

```json
{"type":"limit","max_list_cost":{"amount":"2500","currency":"USD"}}
```

That object goes in the `budget` field. `amount` is a string of whole US cents, so `"2500"` means $25.00, and `USD` is the only accepted currency.

**What counts toward the cap.** Tokens, web searches and running time are priced at public list cost, not at the developer's contracted price. The check happens between model requests, so the total can overshoot by whichever request is in flight. If the agent uses multiagent threads, all of them draw on the one cap.

**Following the spend.** The session's `usage` field gives cumulative `input_tokens`, `output_tokens` and `cache_read_input_tokens`, a `cache_creation` breakdown with 5-minute and 1-hour entries (the default cache TTL is 5 minutes), `active_seconds`, `server_tool_use` counts and `list_cost`, which is also in whole US cents at public list rates. A `session.usage` event carries the same snapshot right before every idle. These numbers only report cost; the budget is what enforces a limit.

**Reaching the cap.** The session goes `idle` with `stop_reason: budget_reached`. History and sandbox are both kept. To continue, the developer either raises the budget or removes it by setting it to `null`. Removal is one-way.

**Scheduled work.** When the same agent runs through a deployment, the deployment copies its budget onto each run.